**A removed user vanished from the users list. Is their history gone?**

*We removed someone this morning and they're already missing from the Compliance API users endpoint. I expected them to stay listed as inactive.*

That behavior is expected. List organization users (`GET /v1/compliance/organizations/{org_uuid}/users`) in the Claude Compliance API includes a person only while they are an active member, and removal drops them from the list immediately. Their history survives. Past activity stays queryable through the Activity Feed for the full retention window, indexed by the same `user_...` ID the person had in the directory. Pass that ID to the Activity Feed's `actor_ids[]` filter to retrieve their events.